**Q: First time submitting an MCP connector to the Claude directory. What badge or tag will people see on it once it's live?**

By default, a published MCP connector is listed with the **Community** label. Anthropic scans each connector submission automatically and, by default, approves it as a Community connector. Some submissions also get a review from a person, and either the scan or a reviewer can ask for changes or decline the listing.

Approval alone doesn't put the connector in the directory. When the developer portal at claude.ai/directory/manage shows **Approved**, someone who can edit the listing has to select **Publish**. The directory also has a **Verified** label for connectors, but there's no application for it.